Laboratory policy for South Carolina Medicaid is contained in the Physicians manual, and Oregon's is part of OAR Division 130 Medical-Surgical. A separate lab manual, rule or chapter is likewise absent in a number of other programs, among them Utah, New Mexico, Nebraska, Montana, Vermont and DC. Anyone looking for state lab policy through the fraud-detection skill in Anthropic's `anthropics/healthcare` repository finds these absences noted row by row in the `STATES.md` checklist.